**Q: I fixed a bug in a plugin that I'd uploaded to our Claude org's manual marketplace. I need to delete the old copy before uploading the new ZIP, correct?**

No deletion is needed. In a manual marketplace (one filled by uploading ZIP files) on a Claude Team or Enterprise plan, a plugin uploaded with the same name as an existing one is saved as a new version of it. The earlier versions aren't deleted by the upload.

Keep the plugin's name unchanged, click "Add," select "Upload a plugin," and choose "Add to an existing marketplace." The fixed file must still be a valid .zip under 200 MB.